# Worked example: checking a setup against Claude Code 2.1.295 limits

A developer runs Claude Code 2.1.295 (October 8, 2026) overnight with one custom subagent and one Model Context Protocol (MCP) server connected over WebSocket (`ws`). She compares her numbers with the limits this release set.

| Item | Her value | Limit |
|---|---|---|
| Distinct skills in the subagent's `skills` field | 35 | 32 preloaded |
| Tool description loaded through tool search | 9,000 characters | 16,384 characters |
| Largest server message | 20 MiB | 16 MiB |

**Skills.** The release limited a subagent to preloading 32 skills from the field, each one once. With 35 names, three are not preloaded. Her subagent has the Skill tool, so it can still invoke them.

**Description.** Before the release, a description loaded through tool search was cut at 2,048 characters, which would have dropped 6,952 of her 9,000. The new cut-off of 16,384 leaves it whole.

**Message size.** Her largest message is 4 MiB over. WebSocket servers received the limit that the other MCP transports already had: a message above 16 MiB is not parsed and closes the connection. Changing transport would not avoid the limit, so she makes the server send smaller messages.

**Retry time.** She uses unattended retry mode (`CLAUDE_CODE_RETRY_WATCHDOG`), which waits out 429 and 529 errors. She wants an upper bound on that wait, so she sets `CLAUDE_CODE_RETRY_WATCHDOG_MAX_WAIT_MS`, the environment variable this release added for the purpose.